Two developers building a Windows training app disagree on how their C# code should call Zoom's native C++ SDK. One wants P/Invoke, and the other wants a C++/CLI wrapper. The Zoom plugin's guide "SDK Wrappers and GUI Integration," in Anthropic's knowledge-work-plugins repository, favors C++/CLI and compares the two on four points:

- Complex C++ objects are difficult with P/Invoke, while C++/CLI supports them natively.
- Callbacks and delegates need manual marshaling with P/Invoke, while C++/CLI bridges them automatically.
- Object lifetime needs manual GC (garbage collector) pinning with P/Invoke, while C++/CLI handles it automatically.
- `std::function` patterns are not supported with P/Invoke, while C++/CLI works with them through `std::bind`.

The callback points bear on their app directly, since the guide's example wrapper uses `std::bind` to connect a native session-join callback that ends up raising a C# event.